**Ticking checkboxes and choosing select options in browser use**

A checkbox can be set with `true` or `false`, and a select can be set by giving an option's visible text or its value, in the Claude API's browser use toolset (`browser_toolset_20260801`). The value is assigned to the form element directly. Three types are allowed in the `value` parameter: `string`, `number` and `boolean`. The element has to be identified by reference, since `target` accepts a `RefTarget` and not a coordinate. The member that does this is `form_input`.